Doing more meaningful work with AI while staying sure of the quality of what reaches the community: these two aims were stated together at the close of an Anthropic Q&A about Claude at a US epilepsy nonprofit. The hope expressed was for "an organization where AI helps us do more of the work that matters, and where we stay confident that what we put in front of our community is valuable and accurate." Those words belong to David-Alexandre Jost, Chief Technology and Innovations Officer of the Epilepsy Foundation.